An administrator at an advertising agency insists she turned on the IP allowlist, but the drift checker a colleague wrote reports it as `false`. Both can be right. The checker reads the Compliance API's effective organization settings endpoint (`GET /v1/compliance/organizations/{org_uuid}/settings`), and its rows give what is enforced, not what was last stored.

For `ip_allowlist_enabled`, a `true` value needs two conditions: the allowlist is on, and at least one range is active. Other rows depend on related features too. `sso_provisioning_mode` reports a configured SCIM mode (SCIM is System for Cross-domain Identity Management) only while directory sync is enabled. `code_execution_network_egress_enabled` reads `false` any time code execution is off.

The colleague's next step is to confirm whether the allowlist has an active range, since an allowlist that is on with none reports `false`.